**Q: Moving my executor to Mythos 5.2. Does the advisor model need to change too?**

Yes, unless it is already one of two models. With the advisor tool, which is in beta, the executor is the main model and the advisor is a second model with its own `model` value. When the executor is Claude Mythos 5.2, that value has to be `claude-mythos-5-2` or `claude-fable-5-2`.

So a migration from `claude-mythos-5` involves two model names if you use the advisor tool. Change the executor to `claude-mythos-5-2`, and in the same update point the advisor at either Claude Mythos 5.2 or Claude Fable 5.2. A Claude Fable 5.2 executor is limited to the same pair of advisors.